Matching a code artifact to the conversation that produced it isn't something the listing supports in the Claude Compliance API. A Claude Enterprise integration can still obtain the code artifacts Claude created in claude.ai chats, which carry IDs prefixed `cart_` and stay out of each message's `artifacts` array. They come back without any indication of their originating chat. The endpoint that returns them this way is List code artifacts.